Subscriber counts at a yoga video streaming service include the staff's dummy logins, even though Claude's reusable query guidance says "always filter" them out. The developer has been correcting totals by hand.

The guidance is an Agent Skill on Claude Platform, and an overlooked rule is something to take to "Claude A," the instance that helps refine the Skill. She shares the current `SKILL.md` and describes the miss. Claude A might recommend any of these changes:

- Stronger language, such as "MUST filter" where the text said "always filter."
- A reorganization that makes rules more prominent.
- A restructured workflow section.

She reviews the suggestions and updates the Skill. The edit still needs checking, so she gives similar subscriber requests to "Claude B," the instance working with the Skill loaded, and looks at whether the dummy logins are now excluded.